**Telling when SDK-based compaction has happened**

A message count that drops from one turn to the next signals that the Anthropic Python SDK tool runner (SDK 0.74.1 or later, `compaction_control` enabled) has swapped its history for a summary. Counting those drops gives the number of compactions in a run.

```python
compaction_count = 0
prev_msg_count = 0
for message in runner:
    messages_list = list(runner._params["messages"])
    if len(messages_list) < prev_msg_count:
        compaction_count += 1
        summary = messages_list[-1]["content"][-1].text
    prev_msg_count = len(messages_list)
```

Here `runner` comes from `client.beta.messages.tool_runner`. The November 24, 2025 Claude Cookbook tutorial reads the count from `runner._params["messages"]`.